A software developer who uses AI agents for programming is puzzled when a colleague in finance says that automating a budget workbook is hard. To him, a grid of cells looks simpler than a codebase.

Anthropic's case study of Shortcut, the spreadsheet tool from Fundamental Research Labs, calls spreadsheet tasks deceptively complex for AI agents and gives two reasons. A single financial model can contain hundreds of thousands of related cells across multiple sheets, and it lacks the scaffolding typically afforded to coding agents. The work itself covers extracting data from documents, creating formulas across interconnected cells, detecting errors, and auditing models. Finishing or auditing a model requires both accuracy and an understanding of how the sheets relate to each other, which is the difficulty the developer's colleague has in mind.